**Why an MCP server is rejected when creating a Bedrock agent**

Declaring a Model Context Protocol (MCP) server is not enough when you create a Claude Managed Agents agent on Amazon Bedrock. Unreferenced servers are rejected, so an `mcp_toolset` in `tools` must point to every one that you declare. Two more rules apply: no more than 20 servers per agent, and no two with the same name. The array governed by these rules is `mcp_servers`, in the body of the beta `POST /anthropic/v1/agents` request.